**Is there a "positive and negative control" for an eval pipeline, like in a lab experiment?**

There is, and an eval for a Claude-powered app should run both before its first paid pass. The positive control is the *oracle*: the reference answers themselves, or an input that must pass. The negative control is the *null*: empty output or a constant answer.

Expect the oracle to score about 100% and the null about 0%. An oracle well short of 100% means correct work is being rejected somewhere, and a null well above 0% means credit is going to outputs that did nothing. Push both through the whole runner-plus-grader pipeline, not the grading function alone, because the purpose is to check the wiring end to end.